**Giving a Managed Agents agent a Skill**

*I know the Messages API way, with `container.skills`. Now I'm moving to Managed Agents, and our Skills live in a GitHub repo. Where do they go?*

Managed Agents uses a different setup for Agent Skills and gives you two options. You can attach skills in the agent's `skills` array, or you can load them from a GitHub repository that is mounted on the session. The second option fits your case, since the Skills already sit in a repository. The `container.skills` list belongs to the Messages API. Skills work with Managed Agents for all models on the Claude API, Claude Platform on AWS and Claude Models on Google Cloud (Anthropic managed).